**Argo CD, `kubectl apply` and Kustomize in a tunnel compromise**

Argo CD and `kubectl apply` (Kustomize included) installs of a Claude Enterprise MCP tunnel follow the Helm compromise instructions wherever the tool has none of its own. Stopping the stack differs: leave out `helm uninstall`, and with Argo CD, turn off automated sync first. After the tunnel is archived, run:

```bash
kubectl delete deployment,replicaset -n mcp-tunnel -l app.kubernetes.io/instance=mcp-tunnel --cascade=orphan
kubectl delete pod -n mcp-tunnel --grace-period=1 \
  -l app.kubernetes.io/instance=mcp-tunnel,app.kubernetes.io/component=gateway
kubectl -n mcp-tunnel get pods
```